A clinical researcher named Tomás has never used an AI tool for work and assumes any course on the topic is meant for programmers. His day is also chopped into short gaps between patient visits and meetings.

Claude Academy's AI Fluency for Scientists (beta) was written for people in his position. Its audience is working scientists in the life sciences, whether they work at the bench, on the computational side or in clinical research, and it asks for no prior AI experience. Lessons run from 2 to 7 minutes each, which suits those short gaps. Most of them are hands-on exercises done in Claude, so Tomás learns by trying things directly instead of only reading about them.